**Which resource types can a session on a `self_hosted` Managed Agents environment take? Hoping for a GitHub repo plus memory.**

Only the memory half of that works. On `self_hosted` environments in Claude Managed Agents, `memory_store` is the sole resource type accepted, which rules out `github_repository` and `file` entries. The memory store (public beta) attaches as it does on cloud sandboxes, through `resources[]` at session creation. In Python:

```python
session = client.beta.sessions.create(
    agent=agent.id,
    environment_id=environment.id,
    resources=[{"type": "memory_store", "memory_store_id": store.id}],
)
```

Check your platform first. Memory stores are not available on self-hosted environments on Claude Platform on AWS or Claude Models on Google Cloud (Anthropic managed).